How workflows compare with agents is the subject of a Claude Academy lesson called "Workflows vs agents". It comes after lessons on three workflow types (parallelization, chaining and routing), on agents and tools, and on environment inspection. Together they belong to the "Agents and workflows" module of the course "Building with the Claude API". In the module just before it, learners set up Claude Code, see Claude Code in action and study enhancements with Model Context Protocol (MCP) servers.